`LastMessage()` is a method on the streaming tool runner, which is in beta in the Claude API Go SDK and which builds each message and runs its tool calls. It takes no arguments and retrieves the last message. The call belongs below the `runner.AllStreaming(ctx)` loop, after iteration has finished, as the final line of this example shows.

```go
runner := client.Beta.Messages.NewToolRunnerStreaming(tools, anthropic.BetaToolRunnerParams{BetaMessageNewParams: params, MaxIterations: 5})
for events, err := range runner.AllStreaming(ctx) {
    if err != nil { log.Fatal(err) }
    for event, err := range events {
        if err != nil { log.Fatal(err) }
        fmt.Print(event.Delta.Text)
    }
}
message := runner.LastMessage()
```